**Mapping the Claude Platform Admin API documentation**

*I thought the Admin API docs were a single page. What else is there?*

The Admin API, which handles organization management on Claude Platform, is documented across six pages under `https://platform.claude.com/docs/en/`:

- the guide, `manage-claude/admin-api.md`
- the reference, `api/admin.md`
- workspaces, `manage-claude/workspaces.md`
- the Rate Limits API, `manage-claude/rate-limits-api.md`
- WIF administration (service accounts, federation issuers, federation rules), `manage-claude/wif-admin-api.md`
- the legacy Usage & Cost Reports, `manage-claude/usage-cost-api.md`

The guide and the reference are the general pages, and the other four each cover one topic. The last describes legacy endpoints that are curl-only and absent from the SDKs.